`SELF_HOSTED_AGENT_PROXY_LOG_LEVEL` is the environment variable that sets the log level of Claude Code's self-hosted Agent Proxy. It accepts two values, `info` and `debug`, and the default is `info`. Use `debug` only while you investigate a problem. Like the proxy's other settings, the variable is read when the proxy starts.

```bash
export SELF_HOSTED_AGENT_PROXY_LOG_LEVEL=info
```